**Q: Bumped `token_lifetime_seconds` to `7200`, yet Anthropic still refuses my provider's two-hour JWTs. Wrong knob?**

Yes. Workload Identity Federation has two separate lifetime settings.

`token_lifetime_seconds` is a resource field that takes an integer from `60` to `86400` (1 minute to 24 hours) and defaults to `3600`. Anthropic rejects values outside that range at request time. Your `7200` is valid, but it isn't the limit your JWT is hitting.

The incoming JWT is checked against the issuer's maximum lifetime: `exp` minus `iat` must not exceed it. That maximum is 1 hour by default, so a two-hour token fails. Raise the maximum for that issuer in the Claude Console, or have your identity provider issue shorter-lived JWTs.